`claude_code.commit.count` is the Claude Code telemetry metric for commits made with Claude assistance. The Claude Code ROI guide in the anthropics/claude-code-monitoring-guide repository rates it medium reliability, because its meaning varies with team commit practices: some teams commit frequently and others commit in large batches. The guide's pseudocode sums it for each developer:

```
developerId = user.account_uuid
commitCount = sum(claude_code.commit.count) by (developerId)
```